Which of the test emails got worse after the last edit? The developer of a sales-email classifier needs that answer, but his copy of the claude-api skill has no `shared/evals/report/build-report.mjs` on disk, so he assumes he must search through result files by hand.

The `/claude-api hillclimb` loop, which repeatedly changes a Claude app and re-scores it on a fixed eval, has a fallback for this case: `shared/evals/report/build-report-lite.mjs`, relative to the skill's base directory. Run with `node` or `bun` on `.claude/hillclimb/<flow>/`, it writes a summary table plus one row per case showing the primary metric in each round. It also links to each trace file, the saved conversation. He reads across a row, finds the drop and opens that trace. The lite report shows only the primary metric, so guardrail, performance, `$/run` and spend columns come from the status table in `narrative.md`.